Build with WordPress, a plugin in the Claude plugin marketplace, comes with four example prompts in its listing. They are "I need a custom block that displays team member cards," "Help me plan a WooCommerce store for my bakery," "I want my site to feel more modern and clean," and "Check my site for accessibility and performance issues." The listing suggests trying prompts like these when asking Claude to build WordPress projects.